**Questions and answers: what makes an eval task revealing?**

*How does Box test for unsupported claims?*
Box, an Intelligent Content Management platform, has an expert write a rubric of weighted criteria for every task. The rubric includes traps, which cost a model credit when it confidently states something the documents don't support.

*Does Box grade on its customers' files?*
No. It grades the deliverables of AI agents using expert-built test cases rather than actual customer content.

*What does a pitfall in numerical data look like?*
Trading firm Optiver has one in its market-data evaluation. Models are given trade messages from several data feeds and asked which are worth combining. Each message has a nanosecond timestamp whose precision must be kept. People and models both tend to convert these timestamps to standard floating-point data types, and the resulting rounding introduces a timing pattern that isn't real into the downstream analysis.

*How can open-ended business analysis be graded?*
Deloitte asks whether the calculations are right, whether it is clear what the evidence shows and what the model assumed, and whether the analysis supports the recommendation. On many of the tasks Deloitte tested, Claude Opus 5.5 met that standard at low effort, effort being the setting that determines how much a model reasons, checks and explores before it answers.

*What happens to a task once it stops telling models apart?*
Rogo, which runs an AI platform for investment banks, private equity firms and other financial firms, retires the tasks that every model now passes and adds tasks that prove each new capability of its product. "Treat the eval as a product, not a one-time report," said Alex Wang, Applied AI at Rogo.